The settings table of a fishing-charter booking tool has a column for "Claude workspace," and the developer filled it with the label she chose, `my-dev-env`. What a run needs, though, is the identifier that came back.

In Claude Managed Agents, creating an environment with the Anthropic PHP SDK returns an object whose `id` property holds that identifier. It starts with `env_`, which makes it easy to tell apart from the name.

```php
$environment = $client->beta->environments->create(
    name: 'my-dev-env',
    config: ['type' => 'cloud', 'networking' => ['type' => 'limited', 'allow_package_managers' => true, 'allow_mcp_servers' => true]],
);
echo "Environment ID: {$environment->id}\n"; // env_...
```

She saves `$environment->id` in the column. When the booking tool starts a session, meaning a run of an existing agent, it passes that value as the `environmentID:` argument of `$client->beta->sessions->create`.